Callum, a new endpoint administrator, has been asked to send Claude's session traffic through the company proxy while keeping `example.corp` hosts direct. The laptops have never had a Claude Code policy file.

For Claude Desktop on 3P, version 1.44121.1 or later, he writes Claude Code managed settings. The `env` block of `managed-settings.json` sets the proxy for the agent, the Claude Code engine that runs sessions in the Claude and Code tabs:

```json
{
  "env": {
    "HTTPS_PROXY": "http://proxy.example.com:8080",
    "NO_PROXY": "localhost,127.0.0.1,::1,.example.corp"
  },
  "parentSettingsBehavior": "merge"
}
```

The last key matters on these laptops. A device's first managed settings must include `parentSettingsBehavior`, or they can replace Claude Desktop's policy, including the sandbox. On devices that already have managed settings, Callum adds the `env` values and leaves that key as it is.